In `#warehouse`, Claude's requests to an inventory host have started coming back with `401`. Fatima is puzzled, because a working key for the same host is attached to the whole workspace and she assumed it would serve as a spare.

Claude Tag doesn't treat wider credentials as backups. When several credentials cover a request to one host, the one from the narrowest scope wins: channel beats workspace, which beats **Slack**, the scope for every connected workspace and channel. If the winning credential gets a `401` or `403`, Claude does not retry with the next one.

The workspace key is used only for requests the channel's credential doesn't cover, for example when that credential is limited to certain paths or HTTP methods. For the failing requests the channel's key is the winner, so that is the credential Fatima needs to look at.